A karaoke bar's song-queue app needs a new voting rule and, separately, a rewritten export script. Neither job suits the read-only reviewer or the test writer, and the developer is tempted to define a second general coder.

In Claude Managed Agents (beta), the lead can spawn a copy of itself instead. Adding `{"type": "self"}` to `subagents.predefined_agents` puts it on the roster beside the specialists. In the Python SDK:

```python
"subagents": {"type": "enabled",
              "predefined_agents": [reviewer.id, test_writer.id, {"type": "self"}],
              "inline_agents": {"type": "disabled"}}
```

The lead picks whom to spawn from each entry's name and description, and the `self` entry appears under the lead's own name. Its `description` can therefore state the use:

```python
description="Plans and makes code changes and integrates specialist reports. A copy can be spawned to own one independent change."
```

The copy runs in its own thread, without the lead's conversation, so its brief must be complete. No agent should be named `self`.